In the initiating-coverage skill from anthropics/financial-services, the Task 3 valuation workflow asks Claude to justify any premium or discount to the peer multiple. The check compares the target's revenue growth and EBITDA margin with the peer medians and also considers the target's market position. In the workflow's made-up example, the target grows 17% against a peer median of 17% and has a 23% EBITDA margin against 23%. Both are marked in-line, so the conclusion is to apply the median multiple with no adjustment.